**How a delete request identifies its profile**

To tell the Claude API which user profile to delete, a request puts the profile's ID directly in the URL, as the last segment after `/v1/user_profiles/`. The ID is a string that begins with the prefix `uprof_`. No other value needs to be substituted into the path, because the beta Delete User Profile endpoint defines just one path parameter. That parameter is named `user_profile_id`, which gives the route `DELETE /v1/user_profiles/{user_profile_id}`.